`client.files().download()` in the Anthropic Rust SDK fetches a file that Claude created, identified by its Files API file ID. Chaining `save_to()` onto the result writes the file to a path. Both steps are async, so each one is followed by `.await?`. In the line below, `file_id` identifies the file and `path` is the destination.

```rust
client.files().download(file_id).await?.save_to(path).await?;
```